The `max_tokens` limit of a Claude Messages API request counts thinking, Claude's reasoning before an answer, as well as the answer. Long thinking can use the entire limit before the answer starts. Two remedies exist: raise the limit, or lower effort, the setting for how readily and deeply Claude thinks. The field is `maxTokens` in PHP, `.maxTokens()` in Java, and `MaxTokens` in C# and Go. In Python:

```python
response = client.messages.create(
    model="claude-opus-5-6",
    max_tokens=16000,
    thinking={"type": "adaptive"},
    messages=[{"role": "user", "content": "Plan a database migration."}],
)
```